A news organization restricts outbound traffic from the pods that link Claude to its editorial tools. One tool server runs in the same namespace as those pods, so the engineer leaves it off her list of destinations and enters only the two servers elsewhere.

That omission matters under the egress policy of the Helm chart for MCP tunnels in Claude Enterprise. A default rule allows pods in the release's namespace, but the first `mcpServers` entry ends that rule. Once she lists anything, she must list the same-namespace server too.

Entries go in `values.yaml` and take either labels with a namespace or a CIDR range, each with a port. Here the last entry covers her local server in `mcp-tunnel`:

```yaml
networkPolicy:
  egress:
    enabled: true
    mcpServers:
      - {labels: {app: docs-mcp}, namespace: docs, port: 8080}
      - {cidr: 10.0.12.7/32, port: 9000}
      - {labels: {app: wire-mcp}, namespace: mcp-tunnel, port: 8080}
```